**I finished with one client this morning and need to move over to another. What actually happens when I change matters in the commercial-legal plugin?**

You run `/commercial-legal:matter-workspace switch <slug>`, where the slug is the matter's lowercase, hyphenated name, such as `zenith-renewal`. The matter-workspace skill in the commercial-legal plugin (repository anthropics/claude-for-legal) then takes three steps. First it confirms that `matters/<slug>/matter.md` exists, and if the file is missing it offers `/commercial-legal:matter-workspace new <slug>` so you can create the matter. Next it edits the `Active matter:` line in the practice-level CLAUDE.md, the plugin's practice profile, so that it reads `Active matter: <slug>`. Finally it shows you the summary from matter.md, which lets you confirm that you are on the right matter.